A team that both builds and deploys AI holds two roles, and the obligations attached to each are kept apart in one of the plugins in Anthropic's claude-for-legal repository. Such a team can expect the plugin's skills to ask, task by task, whether it is acting as builder or as deployer. This separate treatment of the two sets of obligations is how the AI Governance plugin, `ai-governance-legal`, works.